Maren is building an agent that cleans up messy subtitle files for a film archive. Her to-do list begins with plumbing: a function to open files, another to patch them, a pattern search, a shell wrapper and something to look up spellings online.

In Claude Managed Agents, those capabilities come built in as the agent toolset. It contains eight tools: bash, read, write, edit, glob, grep, web fetch and web search. The agent uses them in its sandbox, the environment where a session's tools and code run.

The list covers Maren's plan item by item. Read, write and edit handle the subtitle files, glob and grep locate files and text, bash covers shell work, and web search and web fetch reach the web. She can drop those hand-written functions and spend her time on the archive's formatting rules.